**Q: How does the On-Call Kit carry knowledge forward, both between incidents and to whoever picks up on-call next?**

Anthropic's On-Call Kit does this in two places. Every resolved incident is appended to `lessons.md`, which is checked for known causes during later diagnoses. When a pattern recurs, it gets promoted into the kit's reference files by pull request.

For the handover, there is the `handoff` skill, a markdown instruction file for Claude. It produces a Monday morning handoff that is triage-ready and structured in three parts: what happened, what it means, and what you should do.